# Fork pull requests in Claude Approvals

Claude Approvals adds a GitHub check named **Claude Approvals** to the pull requests that it evaluates. The check follows the repository's policy file, `.claude/approvals.yml`, and reports who still has to approve. When the pull request comes from a fork, Approvals can wait for a maintainer. The word has a precise meaning here: a maintainer is someone with write access to the repository.

A maintainer can be needed at two separate points.

**Vouching.** Policy rules can use classifiers, such as Code Review or a custom classifier. On a fork's pull request, no classifier's answer counts until a maintainer vouches for a commit, and Code Review is no exception. During that wait, for rules that use a classifier, the check's title can read **No classifier result counts on this commit**. The title is the text beside the check's name in the list of checks.

**Approving.** Outside observe mode, and provided that a rule covers a changed file, the check on a fork's pull request can pass only after a maintainer approves. That maintainer has to be someone other than the person who opened the pull request. Observe mode is the mode in which the check normally ends neutral, which GitHub counts as passing, with a title that starts **(observe mode)**.

One step doesn't stand in for the other. A vouch, posted as `@claude approvals rerun` plus the latest commit's full SHA, lets classifiers run for that commit. It isn't an approval, so under the conditions above the check keeps waiting after the vouch until a maintainer other than the opener approves.